**Q: Any data on how much timing matters when you switch effort and add a tool in a long Claude API agent session?**

Anthropic measured it on long sessions of an issue-triage agent, using an earlier Claude model that doesn't run the prefix check. Sessions began at low effort, then moved to default effort and added one tool. Both changes invalidate the prompt cache. Cost per session:

| When the changes were made | Cost |
| --- | --- |
| Mid-session | $0.95 USD |
| On the request that triggered compaction | $0.92 USD |
| On the first request after compaction | $0.75 USD |

Accuracy stayed within run-to-run noise.

On a model that does run the prefix check, editing `tools` can produce a 400 error, so add the tool in a message (in beta) instead.